Working Google credentials don't guarantee access to Claude Models on Google Cloud (Anthropic managed). A service account can present a good access token and still be turned away, because each request also requires a specific IAM permission, and callers receive permissions through IAM roles. When the caller doesn't hold the needed permission, the rejection comes from Google Cloud, and it arrives as an HTTP 403 error.